Read `CMA_SANDBOX_MAX_IDLE` from the old release's `.env` and add 1 minute. The result is how long to wait so that idle sandboxes can save their memory store files before a Docker Compose upgrade of self-hosted Claude Managed Agents. With default settings, the wait comes to 2 minutes. Afterward, run this in the old Compose directory:

```bash
docker compose stop sandbox
```

Add `cma-egress` to the command if you use the egress gateway. Every other service stays up, because the backup needs the stack's database.